**Q: Setting up the help contact for our Claude org. Is the name required? Any length limit?**

The name isn't required. The field is labeled Name (optional), and it accepts up to 100 characters. You can enter either a person's name or a team's, for example "IT Help Desk" alongside a shared inbox address.

It's part of the internal help contact on Claude Team and Enterprise plans, the person or team members ask about access, seats, and features the organization manages. A Primary Owner or Owner fills it in under Internal help contact and clicks "Save changes." Members see the name in Settings > Account together with the email address if you added one.